**`disableDirectMcpSkills` and `disableClaudeAiConnectors` on managed devices**

These two Claude Code keys turn off MCP (Model Context Protocol) skills on devices you manage when set to `true` in a managed settings file or MDM policy. `disableDirectMcpSkills` turns off skills from servers other than connectors. `disableClaudeAiConnectors` turns off the connectors Claude Code fetches, including their skills and tools. They matter because developers can sign in with a personal plan, an API key, or a long-lived token, where the organization's defaults don't apply. Normal resource reads from MCP servers are still allowed when skills are off.